**Q: Attack-surface analysis for MCP: finance group or security group?**

Security group. General threat modeling and analysis of the attack surface across the Model Context Protocol (MCP) belong to the Security IG (Interest Group), and they are out of scope for the Financial Services Interest Group (FSIG). The two groups do exchange work. FSIG feeds the Security IG with financial-sector requirements and with use cases about incident review, and in return it draws on the threat models the Security IG produces. A requirement or an incident review scenario that is particular to finance therefore has a place in FSIG, while MCP-wide threat analysis should go to the Security IG.